**Q: What knowledge does Thomson Reuters actually put in front of users with Claude?**

Thomson Reuters draws on two bodies of knowledge: the expertise of 3,000+ subject matter experts and over 150 years of authoritative content. Anthropic's case study says Claude powers AI features that deliver this expertise to users across all domains. The company came to the project needing an AI solution that could make its large professional knowledge base more accessible and easier to discover, while still meeting strict requirements for accuracy and reliability.